# When the Claude Security check blocks a merge

The Claude Security plugin for Claude Code can run as a GitHub Action that reviews pull requests for vulnerabilities. Its CI guide ties merge blocking to one GitHub feature, the required status check: a failed job stops a merge only when it has been made required. In the sample workflow the job to require is the first one, `claude-security`. That job succeeds in two cases, when the verdict is `pass` and when the run passes with no verdict at all (`skipped`). Every other outcome is a failure.

The `fail_on` input decides which findings count against the job. AI agents assign each finding a severity and a confidence, and both ratings can differ from one run to the next. Setting `fail_on: medium` catches more flaws at the price of more blocked merges. Setting `confident-high` blocks fewer merges, but a real CRITICAL or HIGH finding gets through when its confidence is medium or low.

History affects the result as well. If an earlier run commented on a finding, that finding can still count at its earlier severity in a later run that neither reports it again nor finds it fixed. The carry-over stops when the commented lines change and their code leaves the diff. Flaws that the review's agents judge to be older than the pull request do not, by themselves, fail the job.

The state of the scan is the last factor. An unverified report, or a scan that lost agents, fails the job under every `fail_on` value except `never`. Even `never` does not rescue a scan that fails, runs outside auto mode, or reports less than the job's `scan_effort`. A scan that leaves no complete report also fails under `never`, unless the pull request changes no files. A sparse checkout, or a skipped top-level folder, can still pass.